**Troubleshooting entry: nowhere to add a replacement CA on a Claude Enterprise MCP tunnel**

**Symptom.** A team runs one MCP tunnel from two Kubernetes clusters and wants to replace a certificate authority (CA). The tunnel's **Certificates** list already holds two CAs.

**Cause.** An install is one copy of the tunnel stack, running on a single cluster or host. Whenever an install has a setup token, it adds a CA to the tunnel, and the tunnel accepts no more than two. Here both clusters were deployed with setup tokens of their own, so their two CAs filled the tunnel. A CA replacement needs a free place for the new CA, and none remains.

**Before revoking anything.** Revoking a CA to clear space has an immediate cost: requests fail at once on every install that still uses that CA, and they keep failing until an Owner adds it again or you replace it. Print the CA fingerprint of each install, stopped ones included, and record them. When you remove an install, an Owner matches its fingerprints under **Certificates** and revokes only the ones that no remaining install or added host uses or still has to move to.

**Prevention.** For a tunnel that several clusters serve, bring your own CA and let the clusters share it. One shared CA occupies a single place, which keeps the second open for the day a replacement is due.

**Where to look next.** Credential lifetimes and maximums are collected in the Limits and credentials reference for Claude Enterprise MCP tunnels. Proxy settings and chart values are in the Configuration reference.